In an event-planning team's Slack channel, Claude answers Fatima every time, yet her colleague Ben says it never works for him. Fatima has started guessing at causes.

Claude Tag, which handles `@Claude` mentions in Slack, offers a direct test: Ben mentions `@Claude` himself and reports the exact text of any reply. That reply is the diagnosis.

A message about permissions or access means the organization restricts who can use Claude through the member access setting, and the admin of the organization's claude.ai account is the one to ask about it. A message about guests is a separate case with its own troubleshooting entry.

If Ben gets no reaction and no reply at all, that is unusual when Claude works for Fatima in the same channel. They should send the Claude admin the exact channel and the exact person affected.